A graduate student in a cell biology lab has read a paper whose sequencing reads are deposited in a public NCBI archive, and she wants to run them through a standard pipeline herself. Her difficulty is getting from an accession number to files that a pipeline will accept.

Anthropic's knowledge-work-plugins repository on GitHub covers this in its bio-research plugin, which can be used with Cowork or installed directly in Claude Code. Inside that plugin, the nextflow-development skill includes a reference called GEO/SRA Data Acquisition, stored at `bio-research/skills/nextflow-development/references/geo-sra-acquisition.md`. It describes how to download raw sequencing data from NCBI GEO/SRA and prepare it for nf-core pipelines. The work is done with a script, `scripts/sra_geo_fetch.py`, which takes a GEO study ID such as GSE110004. Her first command would fetch the study's metadata:

```bash
python scripts/sra_geo_fetch.py info GSE110004
```